A freelance grant writer uses several AI agents across her week, and each one needs to be told again that she prefers short paragraphs, a particular budget layout and her own way of structuring proposals. She wonders whether there is a single place to keep those preferences so every agent follows them.

The Notion connector in the Claude marketplace offers one. Its listing calls the feature "Share one brain across agents": users store memories and skills in Notion so that their agents follow their preferences and ways of working. For the grant writer, that means recording her preferences in Notion instead of repeating them in each chat. The listing's tools include notion-memory-search and several skill tools, such as notion-upload-skill and notion-convert-page-to-skill.